Investigations into the networks behind online impersonations were already being carried out by a live, Claude-based autonomous agent when Anthropic published its article "How Outtake built a cyber investigator on Claude" on July 22, 2026. The company behind it, Outtake, is an AI cybersecurity platform founded in 2023, and the agent that was live and running those investigations is called the Recon Agent.